In a wine importer's sync script, the variable holding the position in a long result list is updated inside a `finally` block, so it moves forward even when a request fails. On busy afternoons a few batches never arrive.

The failing requests are 429 Too Many Requests responses from Claude Platform's Compliance API. That saved position is the pagination cursor, and the rule for a 429 is not to advance it. The client reads the `retry-after` response header, waits that many seconds, and retries from the same place.

The order inside the loop becomes:

1. Request the page at the current cursor.
2. On a 429, sleep for the `retry-after` seconds and return to step 1 with the cursor unchanged.
3. On success, store the results, then move the cursor.

A rate-limited page is then delayed rather than skipped.